**`activity_01GPXmAhizavrUuoXNn3tzeA`: the reference event**

`activity_01GPXmAhizavrUuoXNn3tzeA` is the example `anthropic_access` event behind three test vectors for the Access Transparency transparency log (beta, Claude Compliance API). Its canonical JSON is:

```json
{"accessed_at":"2025-07-08T18:39:58Z","accessor_department":"Trust & Safety","actor":{"email_address":null,"type":"anthropic_actor"},"created_at":"2025-07-08T18:40:00Z","id":"activity_01GPXmAhizavrUuoXNn3tzeA","organization_id":"org_015gtSHLz269eTwgrH8NX5yk","organization_uuid":"25f6429a-3293-49bf-afed-cb312911554b","reason_code":"safety_review","resource_details":{"id":"msg_01HXAMPLE12345678","parent":null,"type":"message"},"type":"anthropic_access","workspace_id":"wrkspc_01PaGUP2rbg1XDh7Z9W1CEpd"}
```

An entry is a version byte followed by those UTF-8 bytes, and its leaf hash is `SHA-256(0x00 || entry)` in base64:

- Version `0x01`: `6ro7vTcFq+sYDZiiGvZaFetUIoMSLig3DGDrCKK1HFU=`
- Version `0x02`, same JSON: `1iKC1LbEakcNTfp8OwW4LtItQu4+/K/pzaDDLVIA5XE=`
- With `"user_profile_id":"uprof_01H7Z9W1CEpdPaGUP2rbg1XD"` sorted between `type` and `workspace_id`, rebuilt under `0x02` only: `onAlpkDfdXmHPvbffiTpHAgBacf/mJCzTfNDibDrYp4=`